**Where `effortLevel` covers every model**

`effortLevel` sets a default effort level for every model in Claude Code when it appears in project settings (`.claude/settings.json`), local settings (`.claude/settings.local.json`), managed settings, or the settings passed with the `--settings` flag. The user settings file behaves differently. In `~/.claude/settings.json`, Claude Code ignores the key for Opus 5.5, Sonnet 5.5, Haiku 5.5, Fable 5.2 and newer models.

```json
{
  "effortLevel": "xhigh"
}
```